Channel memory is where Claude Tag knowledge that is specific to one channel belongs. Examples are the channel's preferred output format, a one-off decision the channel made, and who owns what in the team. These don't go in the skills repository, the git repository of an organization's skills, because skills there reach every channel under the scope. That repository is meant for reusable material such as runbooks and API usage.